Letting a source of URLs count completely, or shutting it off, takes a one-field object in the `url_sources` setting of the Claude Messages API web fetch tool: `{"type": "all"}` or `{"type": "none"}`. Selecting by tool needs a `tools` array as well, in which every item has `type: "tool_reference"` and the tool's `name`. Admitting results from the listed tools alone is the `"only"` variant, while admitting all results but theirs is `"except"`. The names in this example are placeholders for declared tools.

```json
{
  "type": "except",
  "tools": [
    {"type": "tool_reference", "name": "read_notes"},
    {"type": "tool_reference", "name": "list_links"}
  ]
}
```